A bulk job that needs Claude to search the web, fetch pages or execute code does not have to run as synchronous Messages API calls. The server-side agentic loop behind those calls is also run by the worker that handles batches. As a result, the Message Batches API accepts every server tool: web search, web fetch and code execution, plus MCP connectors, advisor and tool search.